Code execution and file creation, the Claude app feature for running code and generating documents, has a maximum file size of 30MB per file. The same ceiling governs both directions: files you upload to Claude and files you download from it. Connected apps are the exception, because files you send to them or save from them follow different limits. Claude can also process PDFs larger than 30MB through its computing environment.